**Self-hosted sandboxes on Claude Models on Google Cloud (Anthropic managed)**

Claude Models on Google Cloud (Anthropic managed) supports self-hosted sandboxes for Claude Managed Agents (beta), with an extra requirement: you write the worker yourself. Running a prebuilt worker isn't the path on this platform. The worker is the program that executes the agent's bash and file tool calls on your machines and returns each result.